`max_tokens: 0` turns a Claude Messages API call into a pre-warming request for prompt caching. Such a call renews the lifetime of the cached prefix, produces no output, and is billed at little more than the price of reading the cache. Anthropic's tests showed it refreshing an existing cache entry on four models: Claude Fable 5.1, Claude Opus 5.5, Claude Sonnet 5.5 and Claude Haiku 5.5. The low cost applies while the entry is still live; once it has expired, the call re-writes the prefix at the cache write price.